**Questions and answers on `sources` in `anthropic_beta_claude_tag_slack_channels`**

The Anthropic Terraform provider, in public beta, offers this data source for listing a Slack workspace's channels. Each item's `sources` object records the settings level that each setting's value comes from.

*What does an entry of `items.sources.instructions` contain?*
That attribute lists the settings levels contributing text to a channel's `instructions`. An entry has six read-only members, which match those of `items.sources.guest_policy`: `default`, `slack_channel`, `slack_default`, `slack_grid_channel`, `slack_parent_channel` and `slack_workspace`.

*Do `default` and `slack_default` hold an identifier?*
The schema lists no nested attributes for either one under `items.sources.guest_policy` or `items.sources.instructions`. Identifiers are carried by the channel and workspace members.

*How is a parent channel identified?*
Under `items.sources.environment_id` and `items.sources.guest_policy`, the `slack_parent_channel` member has a read-only string called `slack_channel_id`. Its value is the parent channel's identifier, prefixed `slch_`.

*How is a workspace identified?*
For those same two settings, `slack_workspace` holds the read-only string `slack_workspace_id`, the workspace's identifier, prefixed `slws_`.

*Is that the value to pass as the data source's `slack_workspace_id` argument?*
No. The names match, but the required argument takes Slack's identifier for the workspace, as in the channel object's `slack.workspace_id`, which starts with `T`. The nested read-only `slack_workspace.slack_workspace_id` starts with `slws_`.